**Nulls aside, what kinds of bad data is Claude told to look for when I run /explore-data?**

The /explore-data skill in the data plugin of anthropics/knowledge-work-plugins lists several. Cardinality, the number of distinct values, can surprise in either direction: a "user_id" column with only 50 distinct values is too low, and a column that should be categorical can have too many. Claude checks whether a natural key exists and whether it has duplicates. It flags extremely skewed numeric distributions that could affect averages, and encoding issues such as mixed case in categorical fields, trailing whitespace or inconsistent formats. Suspicious values include negative amounts where only positive ones are expected, future dates in historical data, and obvious placeholders like "N/A", "TBD", "test" or "999999".